# One support agent, three platforms: how the same switch plays out

Consider a support-triage agent built on Claude Managed Agents (beta). It has skills, MCP servers and a memory store. Its owners want bash and file tools to run on their own machines, so they move from a cloud environment to a self-hosted sandbox, where a program called a worker executes those calls.

Part of the outcome is identical on the Claude API, Claude Platform on AWS and Claude Models on Google Cloud (Anthropic managed). The agent definition, the skills and the MCP servers all remain usable. The calling application also keeps its credentials, whether those are an API key, AWS credentials or Google Cloud credentials.

**On the Claude API,** the memory store comes along. The worker gets a new credential, an environment key generated in the Claude Console. If one of the MCP servers is private, an MCP tunnel can reach it from either kind of environment, though tunnels are a research preview that needs an access request.

**On Claude Platform on AWS,** the memory store doesn't carry over, because self-hosted sessions there can't use memory stores. If triage depends on memory, the agent has to remain in a cloud environment. The worker uses platform credentials and no environment key. MCP tunnels are unavailable under both options, since only the Claude API offers them.

**On Claude Models on Google Cloud (Anthropic managed),** where Anthropic operates the service, the same limits on memory stores and tunnels hold, and the worker again authenticates with the platform's credentials. One more task appears: the team writes its own worker instead of running a prebuilt one.